A memory store gives a Claude Managed Agents agent persistence across sessions. It is a collection of text documents, and the agent both reads from it and writes to it. Memory stores also work with self-hosted sandboxes, which are sandboxes on your own infrastructure that run the agent's tool calls. There, your worker handles the transfer in both directions: it downloads the store into the sandbox and syncs it back to the store.